# Decision guide: which message field answers your question in the Python Agent SDK

Messages in the Claude Agent SDK for Python carry several similar-looking identifiers and payloads. Start from what the app needs to know.

**Which single assistant message is this?** Use `AssistantMessage.uuid`, which is unique within the session transcript.

**Which assistant messages go together?** Use `AssistantMessage.message_id`. It is the API message ID, and multiple messages from one turn have it in common.

**Did the main session or a subagent write this?** Check `AssistantMessage.parent_tool_use_id`. `None` marks the main session. For a subagent that Claude started, the value is the ID of the tool call that first started that subagent.

**Which tool use does this user message respond to?** `UserMessage` has a field of the same name with a different meaning: its `parent_tool_use_id` is the tool use ID when the message is a tool result response. On that dataclass only `content` (`str | list[ContentBlock]`) is required, while `uuid`, `parent_tool_use_id`, `tool_use_result` and `origin` default to `None`.

**What data did the tool return?** Read `UserMessage.tool_use_result`, a dict that the SDK passes along from the CLI without modification.

**Which files did an external MCP server link to?** Read `tool_use_result["resourceLinks"]`. When such a tool's result includes `resource_link` blocks, that key holds a list of dicts keyed like the TypeScript `SDKMcpResourceLink` type. Claude sees each link as a text line in the tool result, but an app that renders the files should use the list and leave that text unparsed. The key depends on Python Agent SDK 0.2.150 or later plus Claude Code v2.1.257 or later, which the CLI bundled with that SDK version satisfies. Test for the key first, since some results omit it.